The onboarding notes at a small company that makes veterinary appointment software tell new hires to watch the scheduling agent live from a terminal. A new engineer's laptop still has a copy of the `ant` CLI from a previous project, and he wonders whether it is recent enough.

The number to compare against is 1.32.0. `ant beta:sessions connect`, the command that attaches a terminal to an existing Claude Managed Agents session and follows its transcript live, requires version 1.32.0 or later of the `ant` CLI. If his copy is older, he updates it first; the CLI quickstart covers installing, updating and authenticating. The minimum applies to the command itself, so it holds for the terminal view and for the `--web` browser viewer alike.

```bash
ant beta:sessions connect sesn_011CZkZAtmR3yMPDzynEDxu7
```

Adding the minimum version to the onboarding notes saves the next hire the same question.